No firm quote can rest on a part described only in text, according to the geometry estimate contract of the claude-for-manufacturing plugin; such an estimate supports a ROM, a rough order of magnitude, and nothing more. With no drawing available, the model is built using the calls that path C2 uses, each dimension and tolerance is tagged `from_text`, and `origin` reads `built_from_text` or `hand_entered`. The contract names this case geometry path A.